**`Enter` in the Claude Code `/` command menu**

`Enter` runs the highlighted suggestion in Claude Code's `/` command menu, the list of slash commands that filters as you type. For example, typing `/adddir` highlights `/add-dir` under the highlighting rules of Claude Code v2.1.236 or later, and `Enter` then runs `/add-dir`. The key acts differently when no suggestion is highlighted, as happens after a typo: it submits your text exactly as typed, and Claude Code reports "Unknown command".